After every deployment, a developer at a van-fleet maintenance company runs a small script by hand to give the company's agent its token for a parts supplier. He left the token out of Terraform on purpose, knowing that Terraform stores configured values in plain text in its state.

The Anthropic Terraform provider (in beta) makes the script unnecessary. The secret arguments of an `anthropic_beta_vault_credential` resource, such as `token_wo` and `secret_value_wo`, are write-only: Terraform sends the value to the API but never stores it in state or plans. The variable that supplies such an argument should be declared with `ephemeral = true`:

```hcl
variable "parts_supplier_token" {
  type      = string
  ephemeral = true
}
```

He then sets `token_wo` to `var.parts_supplier_token`. Terraform can't detect a later change to a write-only value, so sending a new token requires changing the companion argument, `token_wo_version`.